SpecSheriff is a plugin listed in the Claude marketplace, and its subject is spec-anchored development. It supplies three things: a set of skills, the SpecSheriff guidelines and the SpecSheriff tools. According to its listing, these hold a specification, its tests and its code to one another. The skills cover tasks such as setting a repository up, adopting existing documents and reviewing the specification with its owners.